**Q: I'm a contracts manager, not an attorney. I assume the setup interview for legal-builder-hub only has options for lawyers?**

No. Part 0 of the `cold-start-interview` skill in the `legal-builder-hub` plugin (anthropics/claude-for-legal) asks who will use the plugin day to day and offers three roles:

1. **Lawyer or legal professional:** attorney, paralegal, or legal ops working under attorney oversight.
2. **Non-lawyer with attorney access:** founder, business lead, contracts manager, HR, or procurement, with an in-house or outside attorney to consult.
3. **Non-lawyer without regular attorney access:** someone handling the work alone.

A contracts manager is named under the second role, which fits if you have an attorney you can consult. If you have no regular attorney access, the third role describes your situation.